On an Enterprise plan, an Owner does not have to handle every grant of tools and repositories to Claude in Slack personally. A member whose custom role includes the `Claude Tag Admin` permission, called a Claude Tag admin, can manage these grants, and a channel manager can create a set for the channel assigned to them. The sets are Claude Tag's access bundles, and outside Enterprise only an Owner can work with them.